"Refine for your constraints" is a follow-up in Claude Academy's workflow improvement planner for Claude.ai. After Claude proposes a workflow solution, the user states the organization's real limits and asks Claude to simplify the plan and make it more accessible. Typical limits include being able to use only free tools, having no technical expertise on staff, and needing the process to work for someone with limited AI experience.